# Decision guide: allowlist, Block all, or a device key for Claude Desktop extensions

Administrators have three ways to restrict desktop extensions, the local MCP servers that members install in Claude Desktop. The controls can be combined, and they differ in what they attach to.

**You want members to use a chosen set of extensions.** Turn on the allowlist, available on Team and Enterprise plans. Don't depend on it alone to control what runs on a computer, and remember that it does nothing about individuals who tamper with local MCP file contents after an extension is installed.

**You want no extensions for accounts in your organization.** Use **Block all desktop extensions**, a beta control for Enterprise plans that needs Claude Desktop 4.29.0 or later. It includes allowlisted extensions. Once Claude Desktop next gets the setting, installed extensions stop working and the directory is hidden. Because the choice follows the account, it leaves a gap: someone using a personal account on that same computer isn't blocked.

**You want extensions off on a computer regardless of who signs in.** Have an IT administrator set a device key. A device key is a setting delivered by your device management tool, in a configuration profile on macOS or in the Windows registry under `HKEY_LOCAL_MACHINE`. It holds for whichever account signs in, and a key that turns off extensions or the directory outranks your organization settings. The key for this case is `isDesktopExtensionEnabled`. With the value `false`, installed extensions no longer load and members can't install new ones.

| Goal | Control |
| - | - |
| Limit installs to a list | Allowlist |
| Stop extensions for organization accounts | Block all (Enterprise, beta) |
| Stop extensions for every account on a computer | `isDesktopExtensionEnabled` set to `false` |